**`compaction` block: two conditions for dropping history**

A `compaction` block, created by the `compact_20260112` edit on the Claude Messages API, lets you drop the messages before it when two conditions hold. It has a summary, and no async tool call was running at it, meaning none had `status: "running"` as its latest result. A block with `content: null` has no summary: the API ignores it, nothing is compacted, and the originals stay. Messages retained for a running call can go at a later block that meets both conditions. Dropping them also undoes any `tool_addition` or `tool_removal` block among them.